File work in a Claude Desktop SSH remote session can continue even when the app does not answer a path check. After roughly 10 seconds without a reply, the Claude Code engine on a Linux or macOS host can validate the path on its own, provided Claude Desktop 6.6395.0 or later started it. Its reference is the `allowedWorkspaceFolders` list as it stood at engine start. Ordinarily, with that list set, Claude Desktop performs the check ahead of every read, search, and edit.